Morningstar Credit Analytics is, in Morningstar's words, an "MCP-powered connector" for Claude. According to Morningstar's listing in the Claude marketplace, it integrates the company's investment data and independent research directly into AI workflows. Morningstar names three kinds of work that it is meant to support: investment decisions, due diligence and portfolio strategy.